**Q: Claude made me a gorgeous slide deck once, after about ten messages of back-and-forth. Do I really have to go through that every time?**

No. Claude can generate great visual designs when it has clear instructions and examples, but getting that quality routinely often takes detailed prompting and iterative refinement. That work costs time and fills up the conversation's context. Skills in Claude address this problem. A Skill is a package of instructions and reference files that Claude consults when a task calls for it. You capture your design process in a Skill once, and you can then activate the same design thinking quickly in any conversation. Code execution and file creation must be turned on under Settings > Capabilities > Skills.